**One coordinator that both manages helpers and hears back from them**

Marisol builds a research assistant for a market analysis firm. Her coordinating agent can start background workers, but it has no way to receive what they find.

The Claude Cookbook recipe "Async multi-agent orchestration" (published June 8, 2026) covers this in its async subagents pattern, built on the Anthropic Python SDK and `asyncio`. The coordinator, called the lead, gets two tool sets. `SUBAGENT_TOOLS` holds the lifecycle tools `create_subagents`, `get_status` and `kill_subagents`. `BASE_TOOLS` holds the messaging tools `send_message` and `wait_for_message`. The recipe's `run_agent` function starts the lead with both lists:

```python
await run_agent(
    hub,
    "lead",
    system="You are the lead.",
    first_user_turn=...,  # the lead's task
    tools=[*SUBAGENT_TOOLS, *BASE_TOOLS],
    extra_dispatch={...},  # handlers for the lifecycle tools
)
```

Here `hub` is the recipe's `Hub`, which keeps an inbox for every agent. With both lists, Marisol's lead can spawn workers and collect their messages.